**Testing an API's logic, HTTP layer and consumers**

An API endpoint can be tested at the level of its business logic, its HTTP layer and the consumers that call it, and Anthropic's Engineering plugin assigns a different test type to each. Contract tests are recommended for the consumers, integration tests for the HTTP layer, and unit tests for the business logic. This guidance comes from the plugin's testing-strategy skill, under the heading "Strategy by Component Type", in the anthropics/knowledge-work-plugins repository on GitHub.